"Revoked, closing the ticket," writes an Owner at a coffee roaster after a credential for the company's Claude Enterprise MCP tunnel appeared in a shared chat channel. The developer of the roaster's wholesale ordering assistant asks whether anything remains to be done.

Something does, because the credential was a setup token. Until a setup token is revoked, its holder can add a certificate authority (CA) to the tunnel or revoke an existing one. Revoking the token ends that ability, but a CA that was added beforehand stays active.

The ticket therefore stays open for a check of certificates and tokens. The engineer who runs the tunnel stack lists the CAs that should be there, and the Owner compares that list with **Certificates** on the tunnel's page and checks each token.